Whether a database runs on MongoDB Community, on Enterprise Advanced, in a local dev container via Atlas CLI, or on Atlas clusters, one Claude marketplace plugin lists all four as supported deployments. That plugin is MongoDB (Self-Managed MCP), which takes a connection string supplied by the user and connects by way of a self-managed MongoDB MCP Server.